**Can I hardcode `ai.mongodb.com` as the host for every Voyage AI key our teams create in Atlas?**

Only if none of those keys is tied to a geography. The general rule is that model API keys from MongoDB Atlas work with `ai.mongodb.com`, which is where you reach Voyage AI models through the Atlas Embedding and Reranking API. For example, text embeddings come from `https://ai.mongodb.com/v1/embeddings`.

Geography-scoped keys are the exception: each one uses the endpoint of its own geography rather than `ai.mongodb.com`. If your teams might create keys of that kind, check how each key is scoped and make the host a configurable value, so that a scoped key can be paired with its geography's endpoint.